The tunnel stack is the software that an organization deploys to run MCP tunnels in Claude Enterprise, and its configuration includes two groups of options: proxy settings and chart values. The stack's components include `tunnel-client` (the tunnel client), `setup` (the setup component) and `mcp-proxy` (the stack's proxy, which connects to the organization's MCP servers). It can be deployed with Helm on Kubernetes or with Docker Compose on a Linux host. The reference topic titled Configuration covers both the proxy settings and the chart values.